**Q: Am I right that omitting `permission_policy` from a toolset on `anthropic_beta_agent` now gives me the default policy?**

A: Yes, since version 0.2.0 of the Anthropic Terraform provider (2026-12-15). A `permission_policy` that the configuration leaves out of a toolset means the default: `always_allow` for `agent_toolset_20260401` and `always_ask` for `mcp_toolset`. A tool that the configuration lists in `configs` takes the policy of its toolset's `default_config`. Nothing changes for the tools of a `configs` that the configuration leaves out.

Before 0.2.0, a deleted line stayed in force, and a later edit to `tools` reset the policy without the plan saying so.